**Q: I'm new to the matter-workspace skill in Anthropic's privacy-legal plugin. When I open a matter's folder, what am I going to find, and which file does what?**

Each matter folder, found at `matters/<slug>/` with the slug being the matter's short name, has three files and one optional subfolder. `matter.md` records the client, the counterparty, the matter type, the key facts and any overrides. `history.md` is a dated log of events, decisions, drafts and reviews. `notes.md` holds free-form working notes. The optional piece is `outputs/`, a subfolder for skill outputs produced for that matter. This layout comes from the matter-workspace skill in the claude-for-legal GitHub repository, which uses the folders to keep each client or engagement's context separate.